**I'm assuming the analyst handoff from prospect-intake in Claude for Financial Advisors goes through /compliance and can then be shared with the prospect. Is that right?**

No, on both counts. The analyst handoff template in the prospect-intake skill is marked "Internal use only — not for prospect distribution", and its footer states that it does not route through /compliance. The header names the prospect in the title, then gives the date the document was prepared and the advisor's name:

```
# [Prospect Name] — Analyst Handoff
**Prepared:** [date] · **Advisor:** [name] · **Internal use only — not for prospect distribution**
```

The footer reads in full: "Internal document for the analyst team building the full proposal. Does not route through /compliance."